**Decision guide: finding a tool by name in the Helium 10 plugin for Claude**

The Helium 10 plugin for Claude publishes its tools by name on its Claude marketplace listing. For research and advertising questions, the words in each name point to a subject. The groups below are drawn from those names.

*Is the question about search terms?* Look among the keyword tools. When the starting point is an ASIN (a product identifier), the matching name is `get_keywords_by_asin`, and when it is a keyword, the name is `get_keywords_by_keyword`. Rank history matches `get_keywords_rank_history`, new suggestions match `get_keywords_new_suggestion`, and keyword analysis matches `analyze_keywords`.

*Is it about a product listing?* Three names apply. `get_listing_details` and `get_listing_score` refer to a listing in the singular, while `compare_listings` refers to more than one.

*Is it about a competitor, or about brand and seller profiles?* The plugin offers `get_competitor_overview` for the first subject and `get_brand_seller_profiles` for the second.

*Is it about advertising?* All five ads tools contain the phrase `ads_query`. Four begin with "get": `get_ads_query_list`, `get_ads_query_materials`, `get_ads_query_platforms` and `get_ads_query_schema`. One begins with "execute": `execute_ads_query`.

A question can span groups. Someone studying a rival product, for example, would find related names in two of them: `get_competitor_overview` and `compare_listings` among the listing and competitor tools, and `get_keywords_by_asin` among the keyword tools.